**Q: How is a single theme laid out in a `/research-synthesis` report? I care about traceability back to participants.**

In the output template of this skill from Anthropic's Design plugin, every key theme has four parts:

```markdown
#### Theme 1: [Name]
**Prevalence:** [X of Y participants]
**Summary:** [What this theme is about]
**Supporting Evidence:**
- "[Quote]" — P[X]
- "[Quote]" — P[X]
**Implication:** [What this means for the product]
```

Prevalence counts how many of the participants the theme applies to, and Summary explains what it is about. Traceability comes from Supporting Evidence, where direct quotes are attributed to participants by number in the form P[X]. Implication then states what the theme means for the product. Later themes repeat the same format.